Someone scanning raw Claude API response JSON for the explanation of a prompt cache miss will not find it under `usage`. That object gives the symptom, such as `"cache_read_input_tokens": 0` with `"cache_creation_input_tokens": 41850`. The cause, here a changed system prompt with an estimated 41850 missed input tokens, is reported by cache diagnostics in a separate top-level key next to `id`, `content` and `usage`, named `diagnostics`. This excerpt shows those two keys:

```json
"usage": {
  "input_tokens": 42,
  "cache_read_input_tokens": 0,
  "cache_creation_input_tokens": 41850,
  "output_tokens": 210
},
"diagnostics": {
  "cache_miss_reason": {
    "type": "system_changed",
    "cache_missed_input_tokens": 41850
  }
}
```